**Is there a per-request flag or a model allowlist for Enterprise Frontier Safeguards?** *I was hoping to opt in call by call from our backend.*

No, the scope is the whole workspace. After Enterprise Frontier Safeguards (EFS) is turned on for a workspace on Claude Models on Google Cloud (Anthropic managed), every request to every model in that workspace falls under it.

For partial coverage, divide traffic between workspaces. Suppose you have a nightly reporting job and an internal chat tool, and you want EFS on the chat tool only: give it a workspace with EFS and leave the reporting job in a different one. The EFS side can't be the Default Workspace, which can't use EFS at all. The feature is in beta.